Late on a Sunday, a seventh-grade teacher pastes in a lesson on cell membranes and writes only, "Can you differentiate this?" She doesn't want a long questionnaire before getting anything back.

Rule R8, scope and defaults, in the science reference of Anthropic's `k12-lesson-differentiation` skill (repository anthropics/k12-teacher-skills) limits the back-and-forth. When tier scope is not specified, the skill tells Claude to ask one combined question before generating:

> "I'll differentiate this into below / at / above grade-level tiers — are those the right three? And any specific learner needs I should know about (ELL levels, IEP goal areas)? If not, I'll apply UDL defaults (sentence supports and vocabulary support across all tiers)."

That single message covers both the tiers and any learner needs. Had she already stated the scope in her request, R8 would have Claude apply its defaults silently and proceed without asking.